Anthropic's "Claude for Security Leaders, Level 2" workshop assumes some prior experience and a practical need. For experience, an attendee should have finished Cyber Level 1 or should already use Claude for security work. For the need, the attendee should have a backlog, a scanner or a release process that they want Claude to help with.